**Q: Before shipping, what should I check in my request settings so a Claude refusal retry doesn't blow up on the backup model?**

A: Check effort level and `speed`. The client-side refusal fallback middleware (beta) doesn't adjust settings for the fallback model, so a value the model doesn't support returns that model's 400 error. Set suitable values on the fallback entry, or remove a field there with `null`:

```json
{"model": "claude-opus-5", "speed": null}
```

One setting is converted for you. `thinking: {"type": "between_tools"}` is sent as `disabled`, unless the entry's own `thinking` applies. Also note that on streaming requests the TypeScript, C#, Java and Ruby SDKs apply only `model` and `speed` from an entry, whereas Python, Go and PHP apply every entry field.